An application that has outgrown the 200K context window or 64K output limit of Claude Haiku 4.5 can get 1M tokens of context and 128K of output within the Haiku line. Prices there begin at $0.10 per million input tokens and $0.50 per million output tokens, compared with $1 and $5. Thinking changes from extended (a manual budget) to adaptive (model-decided, steered by an effort parameter that defaults to `medium` on the Claude API), and knowledge is most reliable through June 2026. The model with these specifications is Claude Haiku 5.5.